An infrastructure administrator, Sven, hosts Claude Code runners on his company's own machines. To save time, the repositories there are partial clones, meaning some git objects are missing locally and have to be downloaded. On one older machine, Claude's sessions now can't get those missing objects when reading from git.

Sven starts these self-hosted runner sessions with `--trust-workspace false`, so they run without workspace trust. Claude Code 2.1.359 (January 5, 2027) changed git reads in self-hosted runner sessions without workspace trust: they need git 2.29 or later to download a partial clone's missing objects. The `--trust-workspace false` flag is one example of how a session ends up without that trust.

He checks the machine's git version and finds that it is below 2.29. Upgrading git to 2.29 or later on that runner meets the requirement, and he keeps `--trust-workspace false` as it was.